**Q: I figured background runs were free since I'm not sitting at the keyboard. Do Claude Code scheduled tasks count against my plan?**

They count. Cloud scheduled tasks in Claude Code, formerly called routines, draw down your subscription usage the same way interactive sessions do, so an unattended nightly run consumes usage like a session that you drive yourself.

Your current consumption is shown at claude.ai/settings/usage. Hourly limits on starting runs also exist, and they are separate from subscription usage. Scheduled tasks are available on Pro, Max, Ultra, Team, and Enterprise plans. They are in research preview, so their limits may change.